Suppose a person used a Google account to sign in to a website while controlling Claude's browser, and they don't want Claude to act as them afterward. They should sign out of both the website and the Google account, and do so before returning control. The same goes for Apple or any other account used for the sign-in. This advice applies to the cloud browser, Claude's beta browser on Anthropic's servers, gradually arriving on Pro, Max, and Ultra.